Cross-surface synchronization of custom Agent Skills is the deploying organization's responsibility. The Claude API, claude.ai and Claude Code (the surfaces) do not pass custom Skills to one another. An organization that deploys on more than one has to implement its own process for keeping the copies consistent, and it should maintain the Skill source files in Git as the single source of truth.